**Q: We raised the attribute size cap for Claude for M365 telemetry, and now long prompts are missing from our OpenTelemetry collector when users close the pane early. Related?**

It can be. As a Claude for M365 task pane closes, browsers limit the requests it sends to 64 KB in total. The add-in uses those requests to deliver the unfinished turn's spans to your custom collector, and any span or log record that does not fit is not sent. The prompt's span goes first, but with a raised attribute size cap a prompt can pass 64 KB by itself. Delivery at close is best effort anyway: some Office apps close the pane without notifying the add-in, and nothing is sent then.